Film crews move between locations, and a production company's network addresses change with each shoot. Its developer already keeps the current addresses in a repository and wants a script to bring Claude's list of permitted addresses in line with that file.

The Admin API gained this capability in beta on December 9, 2026. It became possible to read and to replace an organization's IP allowlist, both for Claude Console organizations and for Claude Enterprise (claude.ai) organizations.

The two operations shape the script. It reads the current allowlist, compares it with the repository file, and, when they differ, replaces the allowlist with the full set of addresses the company wants, including those that stay the same. The beta has its own credentials, beta header, and limits, which the developer looks up in the guide "Manage the IP allowlist with the Admin API" before writing the calls.